**Do I have to update every role when a new feature ships?**

*My understanding is that custom roles on Claude Enterprise are a fixed list, so each new feature means going back and editing roles by hand. Correct?*

That holds for only one of the three Capability access settings. A custom role set to "Only selected" includes just the capabilities you select, so a newly launched capability isn't part of it until you add it.

Roles set to "All capabilities" or "All generally available" pick up new capabilities automatically as they launch. The difference between them is scope: "All capabilities" covers beta and research preview capabilities as well, while "All generally available" covers generally available ones. You'll find the setting on the role's Capabilities tab.